**A status column that cannot name the reason**

A telecom operator's developer builds a viewer for sessions that engineers run on their own machines. When a session fails to open, the product manager wants a column explaining why.

The Compliance API calls these local sessions, and it does not supply that explanation. These two endpoints return an identical 404 `not_found_error` message, `Local session not found.`:

```text
GET /v1/compliance/apps/sessions/local/{session_id}
GET /v1/compliance/apps/sessions/local/{session_id}/messages
```

Any of four causes may lie behind it:

- The session is not in an organization the key can read, which includes IDs from another parent organization.
- The session never existed.
- Zero data retention is in effect for the session.
- All its activity has aged past the retention period of the organization that ran it.

Calling the other endpoint reveals nothing more, so the column should simply read "not retrievable".